**Can I flip retention off again later once a key is on the workspace? Hoping it's just a toggle.**

It isn't reversible. On Claude Platform, after you attach a customer-managed encryption key (CMEK) to a workspace, data retention for that workspace can't be turned off. Treat the attachment as a one-way decision about retention.

If you later want a workspace that doesn't retain data, the route has two steps: create a new workspace, then move your traffic to it. For example, if a support bot's requests run through the keyed workspace and you want them unretained again, you send those requests to the new workspace instead of changing a setting on the old one.